**`allowedTools` wildcard for an MCP server (Claude Agent SDK)**

`allowedTools` in TypeScript, or `allowed_tools` in Python's `ClaudeAgentOptions`, grants permission for tool calls in the Claude Agent SDK. The pattern `mcp__servername__*`, with `servername` replaced by your server's name, auto-approves calls to tools from that MCP (Model Context Protocol) server. Check this setting if Claude sees the server's tools but doesn't use them.

```typescript
options: {
  mcpServers: {
    // your servers
  },
  allowedTools: ["mcp__servername__*"]
}
```

```python
options = ClaudeAgentOptions(
    mcp_servers={
        # your servers
    },
    allowed_tools=["mcp__servername__*"],
)
```